Single sign-on (SSO), directory sync (SCIM) and audit logs come in the same Anthropic plan as the tools employees work with: chat, Claude Code, Cowork and connectors. Enterprise security and compliance is part of the package too, among other features that Anthropic does not spell out in the plan summary. An organization gets this combination by buying the Claude Enterprise plan.